**Plan review: four corrections to a Claude Security adoption draft**

The draft under review proposes adopting Claude Security, Claude's vulnerability scanner (beta, Enterprise plans), and using its launch offer of promotional credits for Claude Enterprise organizations. Four statements need changes.

> "The Claude Code plugin is just another front end for the hosted product."

The Claude Security plugin for Claude Code is a separate feature that shares the underlying technology. It serves users who want the scanner inside their own workflows without Anthropic's hosted agent infrastructure, users with Zero Data Retention (ZDR) requirements, and users who need model access through a third-party provider. It may also run on a different model: hosted scans use a Claude Mythos model, whereas the plugin uses the models available in the user's Claude Code account.

> "Our two credit months begin with our first scan."

They begin regardless of usage. Organizations that already had Claude Enterprise start on October 21, 2026, with months ending November 21 and December 21 at 00:00 UTC. Organizations that sign up later start on their sign-up day.

> "A mid-November Enterprise sign-up still gets both months."

The offer stops at the end of December 31, 2026 (UTC), finished or not. Signing up after November 1, 2026 means receiving less than two full months.

> "The credits are guaranteed and the offer is fixed."

The Claude Promotional Credit Offer Terms apply as well, and they cover when credits can be forfeited and when the offer can change. If they conflict with the Claude Help Center article on Claude Security about this offer, the article takes precedence.